C# developers often configure objects with an initializer, and trying that for custom headers on the Claude API client ends in a compile error. With Anthropic's C# SDK the headers go through the options: either at construction via `ClientOptions`, or afterward via `WithOptions` on a client that already exists. The form to avoid is `new AnthropicClient { ExtraHeaders = ... }`.

```csharp
AnthropicClient client = new();

var withHeader = client.WithOptions(options => options with
{
    ExtraHeaders = new Dictionary<string, string> { ["anthropic-workspace-id"] = "wrkspc_..." },
});
```